**Q: Claude just told my Python app it wants to use one of my MCP server's tools. I thought Claude would run it by itself, but nothing happened. What am I missing?**

When your application holds its own Model Context Protocol (MCP) client, your code executes the tool through that client. The Claude Academy course "Building with the Claude API" adds a `call_tool()` method to the custom client class, which wraps the session (the MCP Python SDK's connection to the server):

```python
async def call_tool(
    self, tool_name: str, tool_input: dict
) -> types.CallToolResult | None:
    return await self.session().call_tool(tool_name, tool_input)
```

The method passes the tool name and the input parameters that Claude provided to the MCP server and returns the result, typed as `types.CallToolResult | None`. Your code then sends the result back to Claude.